The bolna connector gives Claude a defined set of abilities over a user's agents on Bolna, a voice AI platform for phone-calling agents. Claude can list agents and inspect their configurations, review call history and full transcripts, view call batches, check account info and wallet balance, and create or update agents. Four actions are outside its reach: placing calls, starting batches, purchasing phone numbers and spending balance.